**The calculation prompt for Claude Opus 5.6**

The calculation prompt is a line of system prompt text that makes number-only answers from Claude Opus 5.6 more reliable:

```text
Before you give a number, work the calculation out step by step, in your thinking or with a tool, even when the user asks for the number only.
```

It targets requests at the `low` or `medium` effort level, where Claude Opus 5.6 occasionally skips steps and miscalculates when asked for just a number. Add it if your application relies on such answers. Anthropic's testing showed significantly fewer errors and a very small increase in output tokens.